**Is there a way to get ORTEX's market data into Claude, and who actually makes that integration?**

Yes. The Claude marketplace lists a plugin called ORTEX, and it is made by ORTEX itself. Its purpose is to bring ORTEX's proprietary stock and financial data inside Claude. In the marketplace it appears under three categories: Finance, APIs and Finances. The listing leads with short-interest data, such as how heavily a stock is shorted, and also names options data, fundamentals, prices and ETF data among what the plugin covers.